Pseudo-alignment only is the stated purpose of two parameters: `--skip_alignment`, which is false by default, and `--pseudo_aligner`, which starts with no value and is given `salmon` for this use. Skipping adapter trimming has a separate switch, `--skip_trimming`, likewise false unless changed. All three are options of the nf-core/rnaseq pipeline, and these descriptions come from the nextflow-development skill in Anthropic's Bio-Research plugin, whose reference page covers version 3.22.2.